# Timing shapes how Claude's prompt cache is used in batches

More than 5 minutes can go by while a batch of Claude requests is processed, and this affects caching in two ways. Requests built on shared context may get better cache hit rates from the 1-hour cache duration. A pre-warming request, written with `max_tokens: 0`, would create an ephemeral cache entry that likely expires before the follow-up request gets to run, so it is not supported and returns a validation error. The lowest `max_tokens` value that the Message Batches API allows is `1`.